A DevOps engineer at a travel booking startup worries that if someone slips bad instructions to the team's AI agent, it could reach far more systems than its job requires. Anthropic's webinar "How Anthropic secures its agents," scheduled for January 20, 2027, recommends containing the blast radius, meaning how far damage from an agent can spread. It names three tools. Sandboxes are isolated environments for the agent to run in. Egress allowlists restrict outbound connections to approved destinations. Single-purpose agent identities give each agent an identity for one job. The stated aim is to limit what an agent can do "whatever it's told." That suits the engineer's worry: Anthropic assumes any single layer can fail, and these controls limit the agent even when its instructions are bad.